**RECONCILED in the month-end-prep matching logic**

RECONCILED is the mark that the month-end-prep skill in Anthropic's Small Business plugin gives a payment processor deposit in the target month when a QuickBooks (QB) deposit meets two conditions. The amount differs from the processor's net amount by less than USD 0.50, and the date is within 2 days of the processor's arrival date.

```
for each processor deposit in target month:
    find QB deposit where:
        abs(QB.amount - processor.net_amount) < USD 0.50
        AND abs(QB.date - processor.arrival_date) <= 2 days

    if match found:
        mark as RECONCILED
```